**The MCP Inspector's default callback port and concurrent flows**

The default OAuth callback port of the MCP Inspector CLI and TUI, 6276, can be held by only one process at a time. A second concurrent flow fails with `EADDRINUSE`. One fix is a different fixed port for each instance. The other is an OS-assigned ephemeral port, usable when the authorization server supports dynamic redirect-URI registration:

```
--callback-url http://127.0.0.1:0/oauth/callback
```